# How to write one Claude Code agent file for two roles

An agent definition in Claude Code can run as a subagent that Claude delegates to, or as the main session agent, chosen with `--agent` or the `agent` setting. Some frontmatter fields are tied to one role.

```yaml
---
name: triager
description: Sorts failing tests by likely cause
model: inherit
effort: medium
omitClaudeMd: true
initialPrompt: List the failing tests before doing anything else.
---
```

1. **Choose the model.** `model` accepts the aliases `sonnet`, `opus`, `haiku` and `fable`, a full model ID like `claude-opus-5-5`, or `inherit`. Omit it and the subagent model order decides: a per-invocation `model` parameter, the definition's field, `CLAUDE_CODE_SUBAGENT_MODEL`, then the main conversation's model (or the spawning subagent's, when nested).

2. **Set effort for the subagent role.** `effort` is the level used when the agent runs as a subagent. It replaces the session level, though not a value in `CLAUDE_CODE_EFFORT_LEVEL`. The options are `low`, `medium`, `high`, `xhigh` and `max`, subject to what the model offers.

3. **Drop CLAUDE.md for delegated runs.** `omitClaudeMd: true` (v2.1.271 or later) leaves out the user, project and local CLAUDE.md files, which suits work fully specified by the delegation prompt. Managed policy files still load unless this is a managed subagent. As the main session agent, the file's `omitClaudeMd` is ignored.

4. **Give the main-session role an opening move.** `initialPrompt` is auto-submitted as the first user turn when the agent is the main session agent. Commands and skills in it are processed, and it is prepended to whatever the user supplies. Plugin subagents ignore it.